**I mostly skip regular search on Claude Academy and just ask Claude things. How does it find pages for my question, and where can I check which outside companies are involved?**

You can ask Claude a question from either the search box or the Ask Claude button in the corner of the page. From both places, your question is matched to pages the same way semantic search works: by meaning, with the text sent to Google Cloud and the result used to rank pages. This applies if semantic search is available for your organization.

Google Cloud is one of Anthropic's service providers, and they are listed at trust.anthropic.com/subprocessors.